The model name shown next to the send button in a Claude chat is also the control for switching models. That spot displays the currently selected model together with its effort level, the setting for how much thinking goes into a response. Click the name and pick the Claude model you would rather chat with. The "More models" entry opens additional options. This works in a chat you have just started and in an existing chat you have reopened.